# Function calling and silently ignored fields in the OpenAI SDK compatibility layer

When an official OpenAI SDK talks to the Claude API through Anthropic's compatibility layer, an unsupported setting can have either of two outcomes. Some settings are rejected with a 400 error. Most others are accepted and then ignored. The second kind is harder to notice, because the request succeeds.

Function calling shows both outcomes. The `strict` parameter on a function is ignored, so the JSON that Claude produces for a tool call isn't guaranteed to conform to the schema you supplied. An application that needs enforcement should use structured outputs in the native Claude API. The `tool_choice` field fails visibly instead: on some models, forcing a call with `"required"` or with a named function returns a 400 error, and `"auto"` is the value to send.

The word `strict` also appears in `response_format`, where it plays a different part. There, `json_schema` with `strict: true` is the sole accepted form, and `json_object` or `text` returns a 400 error. That requirement says nothing about tool calls.

Another ignored field is `reasoning_effort`. A comparison that varies it across runs is not varying anything on the Claude side.

Content parts follow the visible pattern. The layer has no support for audio or file input, and a message with an `input_audio` or `file` part gets a 400 response.